`/model` works in Claude Code's non-interactive mode, the mode you run with the `-p` flag, on Claude Code v2.1.205 or later. A model set that way applies to the current session only. This is a difference from interactive use, where typing `/model <name>` also saves the choice as the default for new sessions by writing the `model` field in your user settings.